Mintlify is a developer documentation platform whose customers include Coinbase, HubSpot and Perplexity. Anthropic's case study on the company describes three uses of Claude. The first is an AI assistant that answers questions on customers' documentation sites. The second is an automated agent that keeps customers' docs synchronized with changes to their code. The third is internal: Mintlify's own engineers use Claude Code in their daily development work.